**Briefing the first support hire for a grant-proposal editor**

Next Monday a part-time support agent joins a two-person company whose editor helps nonprofits draft grant proposals with Claude. The founder's briefing notes explain the editor's own menus well. They say nothing about what else a customer encounters, and past questions of that kind were answered by guesswork.

Because the editor uses Linked billing in Claude Platform OAuth, the briefing needs three more topics. These are the things that customers of a Linked billing app see, and knowing them is how a developer supports those customers:

* The approval page
* The spend caps
* The emails

The founder should study each one, then give it a heading in the notes. One more line belongs at the top: Claude Platform OAuth is a Beta Service, so its endpoints, parameters, and behavior can change, and it might not be suitable for production use.